**Design note: a test-running agent with async tools on the Claude Messages API**

Our coding agent has a custom `run_tests` tool that takes minutes. We answer its call at once with `status: "running"` and send further `tool_result` blocks for the same call, known as late results, as output becomes available.

**Progress.** A late result may keep `status: "running"`, so we can surface failures before the suite ends:

```json
{
  "type": "tool_result",
  "tool_use_id": "toolu_01",
  "content": "Job 12: 120 of 228 tests done so far. FAILED test_login",
  "status": "running"
}
```

The `tool_use_id` is that of the original call. Our wording always makes clear that the job is unfinished. We track what has been sent so that each update holds new output only, plus the job ID.

**Batching.** We don't send a request per test line, because each update is paid for with a request and a response from Claude. Output goes into a buffer between requests and leaves as one block.

**Repeat calls.** On rare occasions Claude calls the tool again without using the late result. A second run costs us money, so the handler looks for an existing job first. It returns the running job, or the stored result when the job is done, and starts nothing new.

**Approvals.** The agent also has a risky tool that needs the user's consent. When Claude ends its turn during a test run, we deliver the late results in a `user` message. Our approval check does not treat that message as consent, even though it carries the `user` role.